**Q: It has "on AWS" in the name, so I figured AWS runs the Claude Platform on AWS and the data stays inside AWS. Yes?**

No. Anthropic operates the Claude Platform on AWS, and data is processed outside the AWS boundary. Authentication, audit logging and billing are the parts that run through AWS. In its May 11, 2026 announcement, Anthropic called the service a first-of-its-kind offering for the company, giving customers all native Claude API features from day one, and described it as a good option for companies that want the full Claude Platform experience. The path that operates within the AWS boundary, with AWS as the data processor, is Claude on Amazon Bedrock.